**Just-in-time or proactive refresh: a comparison for the Zoom Team Chat API**

An app that calls the Zoom Team Chat API for a user has to replace that user's access token when it expires, a step called a refresh. The token management example in the partner-built Zoom plugin for Claude, found in Anthropic's `knowledge-work-plugins` repository on GitHub, gives two strategies and presents them as an either-or choice.

| | Just-in-time refresh | Proactive refresh |
|---|---|---|
| Trigger | An API call fails with token expiry | `now >= expires_at - 60s` |
| Timing | After the failure | From 60 seconds before the stored expiry time |
| What the app watches | The result of the API call | The current time against `expires_at` |

The difference lies in what starts the refresh. Under the "just-in-time" strategy, the failed call is the signal. Under the proactive strategy, a time comparison is the signal, with a 60-second margin ahead of expiry.

Storage is described once, for both strategies. The plugin's example has the app save `access_token`, `refresh_token` and `expires_at` for each user, and it specifies that `expires_at` is an absolute timestamp. That stored timestamp is the value that the proactive condition reads.

Changing scopes is a separate matter from refresh timing. Scopes are the permissions that an app asks a user to grant. The example warns that when a developer changes the app's scopes, existing users may need to reauthorize, meaning that they grant the app access again. The wording is "may need to", so reauthorization is a possibility to plan for and not a stated certainty for every scope change.